**Q: We turned off the credit beta in our Python Claude client, so refusals come with no token. Do non-streaming fallbacks still happen?**

A: They do. On non-streaming requests, the client-side refusal fallback middleware (beta) retries every refusal, whether or not it carries a credit token. The token isn't a precondition there.

When a token is present, the middleware sends it with `mode: "best_effort"`, which means a token that fails doesn't fail the retry. Streaming follows stricter rules. A streamed refusal with no token is retried only by the Python, Go and PHP SDKs, and only before any output; TypeScript, C#, Java and Ruby return it to you, and all seven return a tokenless refusal that comes partway through.